**Q: We have our own MCP server with a tool that fetches web pages. How do I make Claude Desktop use it for every web fetch? I was thinking of setting it on two servers for redundancy.**

Use `replacesBuiltinTools`, but put it on a single server. Claude Desktop v18.19841.1 (2026-12-01) added `replacesBuiltinTools` to entries in `managedMcpServers` for third-party (3P) deployments. With it, web fetch can get every page through your organization's own MCP (Model Context Protocol) tool.

Your two-server plan would backfire. The option must be set on one server only, or web fetch turns off. Choose the server that should handle page retrieval and set `replacesBuiltinTools` on that entry alone.